A freelance web developer wants to watch an AI model operate a desktop, clicking and typing on its own, but she would rather not assemble a Linux desktop and all its dependencies by hand first.

The Anthropic Computer Use Demo, in the anthropics/claude-quickstarts GitHub repository, runs as a Docker container, and a prebuilt image is published for it:

```
ghcr.io/anthropics/anthropic-quickstarts:computer-use-demo-latest
```

She passes that image name to `docker run` along with her credentials and port mappings. The container can reach Claude in three ways: the Claude API, Bedrock or Vertex. The README's Claude API and Bedrock commands use the prebuilt image, while its Vertex example builds an image locally. Computer use, the feature that lets Claude control a desktop computer, is in beta, and the README suggests a dedicated virtual machine or container with minimal privileges as a precaution.